Editing call sites is only part of moving a Python project from `anthropic` 0.x to 1.x, because the SDK's version is also recorded in the files that declare or lock dependencies. An upgrade that covers some of a project's code also covers those root-level files. They are `pyproject.toml`, `requirements*.txt`, `setup.py` or `setup.cfg`, `Pipfile`, `uv.lock` and `poetry.lock`.